Three people maintain a landscaping company's quote-drafting assistant. They sign in with passwords and check the shared inbox about once a week, and now they want Anthropic's enterprise safeguards for the tool.

Their habits need to change first. Before a company accepts the terms for Enterprise Frontier Safeguards (EFS), in beta on Claude Platform, the Verification Portal at portal.anthropic.com can ask it to confirm that it will meet program requirements. Among them: respond to Anthropic's alerts within 48 hours, report back within 7 days, and use phishing-resistant multi-factor authentication. A weekly inbox check can't meet a 48-hour window, and passwords alone aren't multi-factor. If the team is unsure what a requirement covers, it asks the Anthropic account team or Anthropic support before accepting.